`telemetry_destination_id` and the fields under `delivery_health.traces` are the names that the Claude API's telemetry destinations API returns when a request omits the `anthropic-beta: telemetry-destinations-2026-08-11` header. A destination is an OTLP endpoint that receives OpenTelemetry spans. Four names differ from the beta:

| Without the beta header | Beta name |
| --- | --- |
| `telemetry_destination_id` | `id` in the response to a delete request |
| `delivery_health.traces.last_error` | `delivery_health.last_error` |
| `delivery_health.traces.last_error_at` | `delivery_health.last_error_at` |
| `delivery_health.traces.last_success_at` | `delivery_health.last_success_at` |

The `id` rename applies to the delete response.